**When one of Vanta's compliance tests fails, what happens next? I assume the AI hands back a generic help article.**

The output is tailored to the customer. Vanta's compliance tests verify security controls, and when one fails, Vanta's remediation system uses Claude to analyze the compliance issue and determine the customer's cloud environment. It then produces fix guidance suited to that environment: step-by-step instructions, code snippets, solution templates or AWS CLI commands (commands for the AWS command-line interface). According to Vanta's Claude case study, customers can apply these immediately to resolve the violation. One Vanta healthcare customer quoted in the case study said, "I love how it provides steps for remediation of non-compliance."